**Does the invoice-chase skill send everyone the same overdue reminder, or does it adjust to the customer?**

It adjusts. The invoice-chase skill, part of Anthropic's Small Business plugin in the anthropics/knowledge-work-plugins repository, matches the tone of each overdue-invoice reminder email to how that customer has paid in the past. The rules are kept in a reference file, `small-business/skills/invoice-chase/reference/tone-matching.md`, which holds both the scoring logic and the email tone guidelines. A customer's payment history produces one of three scores (`good-payer`, `occasionally-late` or `repeat-late`), and that score selects a Gentle, Neutral or Firm tone for the reminder. As with every skill in the plugin, it pauses before taking action, so no email goes out without the owner's approval.